**One-off Opus session in Claude Code, default model untouched. Command?**

Pass the model as inline JSON with the `--settings` flag:

```bash
claude --settings '{"model": "claude-opus-5-5"}'
```

That starts a single Claude Code session on Opus, using the model ID `claude-opus-5-5`, and leaves your default model as it was. It works because a value given through `--settings` sits above your user, project, and local settings files for that session without being written to them. Managed settings from your organization still rank above the flag.